**Lecture notes: three nesting levels in a Managed Agents request body**

The JSON that creates a Claude Managed Agents agent (beta) with fewer tools is easiest to remember from the inside out.

**Innermost: one tool.** An item such as `{ "name": "bash", "enabled": false }` concerns a single tool and lives in the `configs` array.

**Middle: the toolset entry.** The entry of type `agent_toolset_20260401` stands for the built-in tools and wraps `configs` together with `default_config`, the toolset-wide defaults. This version keeps the toolset and drops `bash`, `web_fetch` and `web_search`:

```json
{
  "type": "agent_toolset_20260401",
  "default_config": { "enabled": true, "permission_policy": { "type": "auto" } },
  "configs": [
    { "name": "bash", "enabled": false },
    { "name": "web_fetch", "enabled": false },
    { "name": "web_search", "enabled": false }
  ]
}
```

Its `auto` permission policy lets a tool call pause for approval. The answer is `deny` when nobody is watching, and never a blanket `allow`.

**Outermost: the agent.** The entry goes into the `tools` array, and `tools` can be one of just three top-level fields. The other two are `name`, for example `"Restricted Agent"`, and `model`, for example `"claude-opus-5-6"`.

**Transport.** With cURL, the finished body follows `-d` in this command, where `{...}` stands for the JSON:

```bash
curl -X POST https://api.anthropic.com/v1/agents "${HEADERS[@]}" -d '{...}'
```

The bash array `HEADERS` supplies `Content-Type: application/json`, `x-api-key: $ANTHROPIC_API_KEY`, `anthropic-version: 2026-10-21` and `anthropic-beta: managed-agents-2026-04-01`, each preceded by `-H`.